# How to cut the fixed overhead of a pull-request review bot on the Claude API

A review bot opens a separate conversation for each pull request and sends identical instructions and tool definitions every time. These steps reduce what that repeated material costs.

1. **Enable automatic prompt caching.** It is the first lever whenever the same system prompt and tools are billed again on each call.

2. **Move changing values into the user turn.** A branch name, author or timestamp placed above the cache breakpoint (the point up to which the prefix is cached) undermines caching.

3. **Add an explicit breakpoint on the static prefix.** This step beyond automatic caching applies when many independent conversations share the prefix, as they do here, or when layers of the prefix change at different rates. Keep all dynamic content below it.

4. **Look at the spacing between reviews.** Where gaps run past five minutes, use the 1-hour cache TTL (time to live) or a keep-alive. A repository that receives pull requests hours apart is beyond the reach of the 1-hour TTL.

5. **Measure the tool schemas.** With many or heavy schemas, tool search with `defer_loading` lowers cost. Under roughly 10K schema tokens, skip it, because the search step is overhead at that size.

Before making further cache changes, check how well the cache reads. One that already reads well needs nothing more. If some reviews run through the Batch API, misses among concurrent batch requests are not evidence that something is breaking the cache.